**Combining arguments in a Claude Code slash command**

Combining arguments is the plugin-dev command-development skill's name for mixing positional and remaining arguments in one Claude Code slash command. Positional placeholders such as `$1` and `$2` take individual values, and in the skill's example the last placeholder picks up what is left:

```markdown
Deploy $1 to $2 environment with options: $3
```

Invoked as `/deploy api staging --force --skip-tests`, this expands to "Deploy api to staging environment with options: --force --skip-tests". Here `$1` is api, `$2` is staging, and `$3` holds both trailing flags.